**CORS on a connector's authorization server**

The authorization server for a connector (remote MCP server) that users sign in to needs its own CORS setup for the Claude for M365 add-ins on Bedrock, Vertex AI, Foundry, or an LLM gateway. Its metadata and token endpoints return `Access-Control-Allow-Origin`, and the browser sends no preflight for them. Its registration endpoint returns `Access-Control-Allow-Origin`, answers the preflight, and allows `content-type`. When that endpoint is on the MCP server's own origin, it also allows each name in the entry's `headers`.